**Where to look up the UUID before restricting Claude on a network**

Before a proxy can allowlist an organization, an administrator needs that organization's UUID, and its location depends on the account type. In a Console organization it appears in Settings > Organization. On an Enterprise plan, either open Settings > Account or go to Organization settings > Organization and access and scroll to the bottom, where the field is labeled Organization ID. Tenant Restrictions use that value in their allowlist.